A property-management app routes tenant requests with Claude Opus 5 and gets more of them wrong than expected. Its setup has grown in layers: an old thinking setting, rules from different authors that disagree, and a home-made section where the model is told to write notes before answering.

All three are legacy patterns that a prompt audit targets. A prompt audit reviews a prompt against the model that runs it today. In Anthropic's 44-ticket support-desk evaluation, each of six system prompts added a single pattern to one clean prompt. On Claude Opus 5, removing the retired thinking setting, the contradictory rules, and the hand-rolled scratchpad each restored 7 to 11 points of accuracy.

The team should drop the retired thinking setting, settle each pair of conflicting rules, delete the scratchpad instructions, and then score the same tenant requests again on Claude Opus 5.